**Q: Which ranking functions does the SQL skill in Anthropic's data plugin reach for, and how does it write the window?**

Three appear under "Window Functions" in the `sql-queries` skill of Anthropic's data plugin: `ROW_NUMBER()`, `RANK()` and `DENSE_RANK()`. Each is followed by an `OVER` clause that defines the window. The `ROW_NUMBER()` example partitions by `user_id` and orders by `created_at` descending. The `RANK()` example partitions by `category` and orders by `revenue` descending. The `DENSE_RANK()` example has no partition and orders by `score` descending.

```sql
ROW_NUMBER() OVER (PARTITION BY user_id ORDER BY created_at DESC)
RANK() OVER (PARTITION BY category ORDER BY revenue DESC)
DENSE_RANK() OVER (ORDER BY score DESC)
```